**Ask an engineer: do three new requirements mean leaving the Go tool runner?**

*Our Go service uses the Claude API through the SDK's beta tool runner. The product team now wants a person to confirm refunds, a check on each message Claude sends, and one tool that runs asynchronously. Must we rewrite the loop?*

The three requests have different answers.

**Confirming refunds.** A tool call that needs a person's approval first is a valid reason for a manual loop, meaning one the application writes itself. Since your code already runs on the tool runner, the approval gate can go inside the refund tool's handler, the function that executes when the tool is called.

**Checking messages.** Step the runner with `NextMessage()` or `All()` and read every message to inspect or validate it. If a check shows that the following request should change, adjust it through the runner's public `Params` field.

**The async tool.** This one forces the change. The tool runner has no support for async tools, so they require a manual loop, and that loop must follow the async-tools pattern. The standard manual loop is the wrong template for it.

For comparison, the standard manual loop has four duties: describe tools with `ToolParam`, check `StopReason` on each response, execute the tools in your own code, and send `tool_result` blocks back to Claude.

The remaining reasons to choose a manual loop are custom logging and conditional execution. A service with none of these needs is better placed on the tool runner, which is the recommended option.